Calling a tool on an already configured MCP server automatically, at a chosen point in a Claude Code session, takes two pieces of information: which server and which tool. They go in the required `server` and `tool` fields. Arguments, if the tool needs any, go in the optional `input`, and the optional `onFailure` is set to either `"continue"` or `"block"`. A handler built from these fields plus the common ones is an MCP tool hook, declared with `"type": "mcp_tool"`.